**`resultType` in the MCP Tasks extension**

`resultType` is the discriminator field on a Model Context Protocol result object, introduced by SEP-2322. A task-eligible request may return its standard result or a `CreateTaskResult` (a task handle), and `resultType` tells them apart. SEP-2663 (created 2026-04-27) adds the value `"task"`. Servers MUST set `resultType` to `"task"` on a `CreateTaskResult` and MUST NOT set it to `"task"` on other result types. The current specification is authoritative over SEP-2663, a historical record.

```typescript
// "task" is introduced by this extension.
type ResultType = "complete" | "input_required" | "task" | string;
```